**New to agent loops here. If my Claude agent makes dozens of tool calls, does it have to stop and think after each one?**

It doesn't, if you use adaptive thinking. With this setting in a Messages API request, Claude can think between tool calls when a result is surprising and skip thinking when it isn't:

```python
THINKING = {"type": "adaptive"}
```

The value is sent as the request's `thinking` parameter. The Claude Cookbook's Python agentic search harness uses it with `claude-sonnet-5-5`, alongside effort, a task budget and compaction, as one of four request-level settings that govern how hard Claude works and how it manages context. In a research loop, a search result that contradicts earlier findings is the kind of surprise where Claude can pause to think before the next call.